**Q: We haven't touched our Microsoft 365 scopes, so a Claude Desktop update can't give Claude new write abilities, right?**

It can. Claude Desktop 19.9903.0 added write tools to the local Microsoft 365 connector under scopes your entry may already list: `sharepoint_create_sharing_link` under `Files.ReadWrite.All`, and `sharepoint_create_list_item`, `sharepoint_update_list_item`, and `sharepoint_delete_list_item` under `Sites.ReadWrite.All`. They appear when a device updates. If the entry's `toolPolicy` (its per-tool approval settings) sets `"*"` to `"allow"`, Claude calls them in the Claude tab without asking the user. To keep a tool off, set it to `"blocked"` before devices update:

```json
{
  "toolPolicy": {
    "sharepoint_create_sharing_link": "blocked",
    "sharepoint_delete_list_item": "blocked"
  }
}
```